**Where a custom tool's permission setting goes, and what applies without one**

Define a client-side custom tool in Claude Managed Agents with only a name, a description and an input schema, and it falls under the default policy, `always_allow`. To change that for one tool, add a field to that tool's own object, at the same level as `input_schema`. The field is `permission_policy`, and the alternatives to the default are `always_ask` and `auto`. For example, this line goes beside the schema:

```json
"permission_policy": { "type": "always_ask" }
```